**Q: I assume I pass my org name as a command-line argument when starting tres-erp-rule-suggestions?**

A: No CLI argument is needed. In the TRES Finance plugin's tres-erp-rule-suggestions skill for Claude Code, the org name comes from `get_viewer`. Step 1 tells Claude to validate the connection to the tres-finance MCP server and identify the organization with this GraphQL query:

```graphql
query { viewer { orgName displayName organizationSettings { calculateCostBasisByInternalAccount costBasisStrategy } } }
```

The result gives the org name, its display name and its cost basis settings. If the MCP is not connected, or the organization it returns isn't the one you meant, the skill instructs Claude to ask you to reconnect.